**Limiting a Bedrock session list by creation time**

Selecting Managed Agents sessions on Amazon Bedrock by when they were created comes down to whether the boundary moment itself should count. For a lower bound that includes the boundary, the beta List Sessions endpoint (`GET /anthropic/v1/sessions`) offers `created_at[gte]`, and for one that leaves it out, `created_at[gt]`. An upper bound works the same way: `created_at[lte]` keeps a session created exactly at the given time, while `created_at[lt]` drops it. All four take date-time strings.

```http
GET /anthropic/v1/sessions?created_at[lt]=2026-03-15T10:00:00Z
```